**JWKS reachability, mode by mode**

JWKS reachability comes last among the manual checks for a failed Workload Identity Federation exchange on Claude Platform. The JWKS is the issuer's public key set, and the test follows the issuer's `jwks.type`:

- For `discovery`, fetch `<jwks.discovery_base or issuer_url>/.well-known/openid-configuration` over public HTTPS on port 443 and confirm that `jwks_uri` resolves.
- For `explicit_url`, fetch the JWKS URL directly.
- For `inline`, confirm that the signing key has not rotated since you registered the keys.